A container ID identifies the sandbox in which the Claude API's code execution tool ran Claude's commands. It arrives as `id` in the response's top-level `container` object, next to an `expires_at` timestamp, whenever Claude runs code. Sending that value as the top-level `container` parameter of a later request keeps Claude working in the same sandbox. An expired container can't be reused: a request that references it returns an error, and resending without the `container` parameter gets a new container.